**Splitting cases and conversations across buckets**

An architect for a property-maintenance dispatch tool drafts a layout with a small bucket for safety case records, watched by the review team, and a larger one for readable conversation copies. A fallback version of the plan takes the case records and declines the conversations entirely.

Neither layout is available in Enterprise Frontier Safeguards (EFS), which is in beta. A single setting, **Safety Case and Transcript storage**, controls both kinds of data. Transcripts (readable copies of prompts and responses) and Safety Cases (identifiers and details such as status and policy categories) go to the same bucket, and you can't select one without the other.

The architect should plan one bucket that receives both. Because Transcripts might include requests that never lead to a Safety Case, the plan should also settle who can read that bucket.